The release manager of an e-book reader app plans to restrict the company's Claude organization to known networks. Her rollout plan says "the settings page will warn us if we forget something."

It will warn about much less than that. When an IP allowlist (a beta feature) is saved, the settings page checks one thing: the address she is connecting from at that moment, to make sure she isn't about to lock herself out. It doesn't check the servers, her teammates, or the address she might connect from tomorrow.

The plan needs an inventory step before the save. She should collect the public IPv4 and IPv6 addresses of:

- data centers and CI systems
- offices, VPNs, and proxies
- the workers of any self-hosted sandboxes

A forgotten summarization server would pass unnoticed at save time, and its Messages API calls would then fail with a 403 `permission_error`.